**Briefing: AI School by MakeBox**

AI School by MakeBox is a plugin in the Claude marketplace, and its listing presents it as MakeBox's AI school delivered as an MCP App. The listing page carries an "Add to Claude" link.

**What it teaches.** The listing describes a personal learning path for each learner, along with practical lessons. Those lessons cover six subjects: AI assistants, agents, Codex, coding agents, MCP and SaaS.

**What it offers beyond lessons.** Three further things are named in the plugin's description. One is project scaffolding, meaning a starting structure for a learner's own project. Another is reviewed answers. The third is a way to send requests to a human teacher.

**What it connects to.** The plugin ships with a connection called Makebox AI School, and that connection points to school.makebox.ai.

**What is inside.** Apart from the connection, the listing shows five entries under four names:

- `lesson-navigator`
- `mentor-requests`
- `project-starter`
- `school-mentor`
- a second `school-mentor`, listed separately and described as a patient AI-school mentor for guided sessions

The name `school-mentor` therefore appears twice among the contents of AI School by MakeBox, each time with its own description.